# `headersHelperArgs` and `envHelperArgs` in Claude Desktop

`headersHelperArgs` and `envHelperArgs` hold arguments for the helper script of a `managedMcpServers` entry, the managed configuration for an MCP server. Claude Desktop v3.6556.1 (2026-10-22) added them: `headersHelperArgs` for remote and web search entries, `envHelperArgs` for local entries. The same release gave an entry's helpers, `oauth.clientSecretHelper` included, the entry's `name` in `CLAUDE_CODE_MCP_SERVER_NAME`. Earlier releases ignore the lists and run the helper with no arguments.